A backend developer named Tomás keeps a spreadsheet of "before and after" settings for the endpoint that receives his team's traces, filled in by hand whenever someone remembers. He wants a script to produce those rows.

The Compliance API already stores both sides of such a change. In `GET /v1/compliance/activities`, a `platform_telemetry_destination_updated` activity describes an edit to a telemetry destination, an endpoint registered to receive telemetry. Every entry in its `updates` array has a `type` and two strings, `previous_value` and `current_value`:

```json
{
  "type": "workspaces",
  "previous_value": "all",
  "current_value": "include"
}
```

The `type` names the destination field that changed: `endpoint_url`, `traces_content_mode`, `traces_endpoint_url`, `workspaces` or `unspecified`. Tomás can write one row per entry and should handle `unspecified` too. Previous and current values exist only for the endpoint URL, traces URL, content mode and workspaces type.